**Q: Am I right that I can kick off a Claude Cowork task at my desk and then look in on it from my phone?**

Yes. That is one of the changes Anthropic announced on July 7, 2026, when Claude Cowork began rolling out in beta to mobile and web, starting with Max users. Cowork is where you hand Claude a task to work through, and with the mobile and web versions the work follows you between devices. You can begin a task at your desk, check its progress from your phone, and collect the finished output anywhere. Your sessions and files travel with you on any device.